**Q: I'm building the payload to create a Tres Finance ERP rule and want the full list of things it can filter on. What's available?**

The tres-erp-rule-suggestions skill in the TRES Finance plugin documents the `filters` object of the upsertRule input, the mutation that applies a rule. Its array fields are `assetClassNames`, `wallets`, `senders`, `recipients`, `platforms`, `tags`, `actions`, `contracts`, `specificIds`, `walletTagsSenders`, `walletTagsRecipients`, `financialActionGroups`, `contactGroupsSenders` and `contactGroupsRecipients`. Three more fields, `isInternalTransfer`, `fromDate` and `toDate`, appear as null in the skill's example.

Each `assetClassNames` entry has `id`, `name`, `symbol`, `isVerified` and `assetClassId`:

```json
{"id": "Ethereum#verified", "name": "Ethereum", "symbol": "ETH", "isVerified": true, "assetClassId": null}
```